**When self-serve HIPAA enablement isn't possible in Claude Enterprise**

Being on a Claude Enterprise plan doesn't guarantee that HIPAA can be turned on from organization settings, and some organizations may have to request it from Anthropic Support. A Primary Owner learns the next step by hovering over the grayed-out "Enable" button, and contacts Support if the text there says to. A request alone doesn't finish the job: the HIPAA Compliance section must display its checkmark first.